To learn which kind of content dominates a Claude agent's context, loop over the conversation's `messages` and record character lengths by type: plain strings as prompts, `tool_result` as tool output, `text` as reasoning, and serialized `tool_use` inputs as call records. A condensed Python version follows.

```python
for msg in messages:
    content = msg.get("content")
    if isinstance(content, str):
        prompts.append(len(content))
    elif isinstance(content, list):
        for block in content:
            bt = block.get("type")
            if bt == "tool_result":
                body = block.get("content", "")
                body = body if isinstance(body, str) else json.dumps(body)
                results.append(len(body))
            elif bt == "text":
                reasoning.append(len(block.get("text", "")))
            elif bt == "tool_use":
                calls.append(len(json.dumps(block.get("input", {}))))
```

The Claude Cookbook's context engineering notebook implements this approach as `_bucket_context`.